# How to create a customer-linked EFS workspace with the Admin API

On Claude Platform, a company that serves its own customers can give one customer a dedicated workspace with Enterprise Frontier Safeguards (EFS). The workspace uses an Amazon S3 or Google Cloud Storage bucket that the customer holds and that your company has already registered. You need the Organization Admin role and a user profile for the customer that Anthropic has approved.

Make the create-workspace call with a credential that can attach storage, and fill in four fields:

| Field | What goes in it |
| --- | --- |
| `user_profile_id` | The customer's user profile ID |
| `safeguards_storage` | The customer's registered bucket |
| `transcripts_storage` | The same registered bucket |
| `external_key_id` | The customer's encryption key, if you registered one |

The first field creates the link between workspace and customer. The two storage fields take one and the same bucket. The last field depends on an optional step: when the customer has no registered key, there is nothing to put in `external_key_id`.

SDK languages spell the link field differently. What the table calls `user_profile_id` is `userProfileId` in Java, `userProfileID` in PHP, and `UserProfileID` in both C# and Go.

One response sends you away from the API. If the request comes back with `baa_confirmation_required`, create the workspace in the Claude Console. There, follow **Create workspace** on the Workspaces page and select **Use this workspace exclusively for one of your customers**, **Enterprise Frontier Safeguards**, the customer's bucket for both storage settings, and any key that you registered for them.